Claude Code can delegate a task to a helper that has its own context window, its own custom system prompt and a specific set of tools, while your permission rules still apply to it. The helper does the assigned work, and what returns to your main conversation is a summary. Claude Code calls this kind of specialized AI assistant a subagent, and its built-in ones include Explore, Plan, and general-purpose.